Seeing only the remote sessions that belong to a few particular people starts with looking up their IDs through the Compliance API's List organization users endpoint. The Claude Enterprise remote session list at `GET /v1/compliance/apps/sessions/remote` can then be restricted to those owners, at most 10 and at least 1 per request. The results will contain no agent-owned sessions, agent-owned Claude Tag sessions among them, because only the owning user is compared. The parameter that carries the IDs is `user_ids[]`.